**How a client knows the agent's stream has finished**

A client calling the research agent from the Claude Cookbook's "Hosting your agent" notebook (published May 22, 2026) receives output piece by piece. Every message produced by the Python Claude Agent SDK is sent as two lines: `event: message` first, then `data:` with a JSON payload. Passing `-N` to curl disables buffering so these events show as they arrive:

```bash
curl -N -s -X POST http://localhost:8000/sessions/demo-1/messages \
  -H 'Content-Type: application/json' \
  -d '{"prompt":"Tell me more about the second one."}'
```

The final event has nothing in its `data:` line, and its name is `event: done`.